**A skipped renewal right after running setup**

Renewal of a Claude Enterprise MCP tunnel's server certificate skips on a retry when setup has just issued a new certificate, which is expected. That setup run takes a new token if the setup component created the certificate authority (CA), and none if you created it. You reach this path when the first renewal attempt logs `setup did not finish the change to a new CA` or `run init first`.